**A colleague added a beta header "for async tools" when we adopted server-side `fallbacks`. Is that comment accurate?**

The header belongs there, but the comment gives the wrong reason. Async tools on the Claude Messages API let your application answer a slow tool call with a `tool_result` whose `status` is `"running"` and send the real result later. They need no beta header and no beta call.

Server-side `fallbacks` is the beta feature in your setup. Combining it, or any other beta feature, with async tools means calling `client.beta.messages.create` and sending the beta header of that feature. So the comment should name `fallbacks`. If you later drop every beta feature, the async tools loop works through `client.messages.create` with no beta header.